**Curious about the design here: why is Claude Managed Agents left out of Zero Data Retention and BAA coverage?**

The reason is that it keeps state on purpose. A session, meaning a running agent instance working on a task, is long-running and resumes cleanly after a pause. To support that, conversation history, sandbox state, and outputs are stored server-side.

Because of this storage, Claude Managed Agents (in beta) is not currently eligible for Zero Data Retention (ZDR) or for HIPAA Business Associate Agreement (BAA) coverage. ZDR has one exception: self-hosted Claude Managed Agents under Legacy ZDR, where you store that data yourself. That exception concerns ZDR only. You still control what is stored, and can delete sessions and uploaded files through the API at any time.